Guessing from the currently open file is one way for Claude to handle a question about a developer's work; reading the real Git history and the real issue trackers is another. The second approach is what the GitKraken plugin claims to offer. Its marketplace listing says the agent answers "from what's actually in your history and your trackers, not what it can guess from the open file."